**Q: Claude made a revenue chart in my Google Slides deck last week. The numbers have changed and the chart hasn't. I assumed it was linked to the sheet.**

It's a picture. In Google Slides, Claude for Google Workspace (in beta) inserts the charts it creates as images, not as linked Sheets charts, so they do not update when the numbers change. Ask Claude to regenerate the chart.

If your deck also contains an existing linked chart, Claude cannot refresh it. Change the source sheet, then click "Update" on the chart yourself.

One related rule covers other images: Claude cannot insert an image from a web address without your approval, and it needs that approval each time.